A small team building an IT helpdesk agent has started a wrapper class. It tracks whether this is the first turn, remembers the last response `id`, attaches a header and resends everything after a 404. The class keeps growing.

The SDK already includes this logic as the thread helper for message threads, the Messages API beta that keeps a conversation on the server so that later turns send only new messages. The helper is created with the same fields as a Messages request, such as `model`, `max_tokens` and `system`, and then takes one turn at a time. In Python it is `client.beta.messages.thread(...)`, followed by `thread.send(...)`.

It builds every request. The first turn creates the thread and later turns continue it. The helper adds the `message-threads-2026-08-12` header, and it replays the full conversation when a continue request returns `thread_not_found`.